To keep an idle Claude Code cloud session on a self-hosted runner while its processes run, have the host keep changing a file and tell the runner which file that is. From Claude Code v2.1.311, you point to it with `--hold-idle-file` or the `SELF_HOSTED_RUNNER_HOLD_IDLE_FILE` variable, neither of which is set by default. A session can't be held forever this way, because `--max-hold-min` caps the hold. Self-hosted environments, where runners execute sessions on your hosts, are a public beta for Team and Enterprise plans.

```bash
export SELF_HOSTED_RUNNER_HOLD_IDLE_FILE=/var/run/runner/hold
```